# Decision guide: which conversation content should Claude Code telemetry include?

Claude Code's OpenTelemetry export has separate environment variables for each kind of content, all disabled by default. Choose by what you want to see in the backend.

| You want | Set | Keep in mind |
| - | - | - |
| User prompt text | `OTEL_LOG_USER_PROMPTS=1` | Response logging inherits this value when its own variable is unset. |
| Response text on `assistant_response` events | `OTEL_LOG_ASSISTANT_RESPONSES=1` | A value of `0` keeps responses redacted. |
| Tool parameters | `OTEL_LOG_TOOL_DETAILS=1` | This covers tool events and span attributes. |
| Tool content in the `tool.output` span event | `OTEL_LOG_TOOL_CONTENT=1` | Tracing is required, and content stops at the content limit (60 KB by default). |
| Full Messages API request and response JSON | `OTEL_LOG_RAW_API_BODIES` | Bodies can hold the entire conversation history. |

Prompts without responses takes two settings: `OTEL_LOG_USER_PROMPTS=1` and `OTEL_LOG_ASSISTANT_RESPONSES=0`.

Tool parameters means Bash commands, MCP server and tool names, skill names, user-authored workflow names and tool input. Unset differs from `0`: unset can let third-party plugin and skill names show in `plugin.name` and `skill.name`, and `0` hides them. Under any value, some span attributes such as `tool_name` carry MCP server and tool names. In sessions Claude Desktop owns, `tool_decision` and `tool_result` events keep `mcp_server_name` and `mcp_tool_name` for its in-process servers. Span attributes also carry tool content under gates of their own, apart from `OTEL_LOG_TOOL_CONTENT`.

Raw bodies arrive as `api_request_body` and `api_response_body` log events. The value `1` sends them inline and truncated at the content limit, while `file:<dir>` stores them whole on disk with a `body_ref` pointer in the event. Turning this on implies consent to everything the prompt, tool-details and tool-content variables would reveal.